**Returning your tool's output to a Managed Agents session**

Custom tools in Claude Managed Agents (beta) execute in your own system, so their output has to be sent back and matched to the call that requested it. The name, input and `evaluated_permission` arrive on an `agent.custom_tool_use` event. Once the call is allowed, a Python client runs its own `call_tool` function and replies:

```python
output = call_tool(event.name, event.input)
client.beta.sessions.events.send(
    session.id,
    events=[
        {
            "type": "user.custom_tool_result",
            "custom_tool_use_id": event.id,
            "content": [{"type": "text", "text": output}],
        },
    ],
)
```

The matching parameter, `custom_tool_use_id`, is `CustomToolUseID` in C# and Go, `customToolUseID` in PHP and `customToolUseId` in Java.